A developer holding material in plain text form, such as meeting notes, gained a way to supply it to Claude as a document on January 23, 2025. That was the day the Messages API of the Claude Platform added support for two kinds of document. One kind was plain text documents, and the other was custom content documents.